**Worked Example: Four Prompts for Jotform App Builder**

The Claude marketplace listing for Jotform App Builder, a connector for making no-code apps, sorts its uses into four kinds of task and gives one sample prompt for each. The prompts show how a request is phrased in plain language.

**1. Creating apps with natural language.** A restaurant owner starts from nothing and writes:

"Create a menu app for my restaurant with food categories, prices, and online ordering"

According to the listing, a description of what the user wants to build is what Jotform App Builder works from. It generates a ready-to-use app, which the user can then refine by continuing the conversation in Claude.

**2. Customizing existing apps.** Here the app already exists, so the prompt calls it by name and says what to add:

"Open my 'Employee Onboarding' app and add a welcome page, onboarding form, and resource section for new hires"

**3. Managing users, data and workflows.** The third prompt asks for three changes to a portal:

"Update my 'Customer Portal' app to manage customer information, set user permissions, and automate service request workflows"

**4. Configuring and publishing apps.** The last prompt adds features and prepares the app for other people:

"Update my 'Event App' with attendee registration, payment collection, and event resources, then get it ready to share"

Only the first prompt asks for a new app. The other three name an existing app in single quotation marks and then list the changes wanted.